**System messages aren't allowed in `initial_events`, right?**

*That's what I learned building Claude Managed Agents sessions, so I told my team it applies to cron jobs as well.*

That rule holds for sessions only. A scheduled deployment, which creates a session each time its cron schedule fires, does accept `system.message` in its `initial_events`, whereas a session's own `initial_events` do not. The extra type doesn't change the starting requirement: the deployment's list must still contain at least one `user.message` or `user.define_outcome`. A `system.message` can sit in the list together with one of those, but it cannot be the event that satisfies the requirement. Deployments are a beta feature behind the `managed-agents-2026-04-01` header.